`shared.reflect_prompt` is the field where Anthropic's `k12-lesson-differentiation` skill stores the open-ended reflective prompt that ends every math worksheet. The skill's math reference requires one such prompt on all three tiers (below, at and above) and makes it optional for none. Its examples are "Explain your thinking," and "What strategy did you use and why?" The prompt must also be named in each tier's Worksheet tasks line in the teacher plan, because a printed task the plan never mentions counts as a failure.